**Code review question: a colleague's Ruby loops over the Claude reply and checks `block.type == :text`. Why the loop, and why a symbol?**

In the Anthropic Ruby SDK, `anthropic.messages.create` returns a message whose `content` is a list of blocks, so the code has to walk that list. Each block has a `type`, which you compare with the symbol `:text` before reading `block.text`. The call itself takes `max_tokens`, `messages` and `model`:

```ruby
anthropic = Anthropic::Client.new
message = anthropic.messages.create(
  max_tokens: 1024,
  messages: [{role: "user", content: "Name three Ruby web frameworks"}],
  model: Anthropic::Model::CLAUDE_OPUS_5_6
)

message.content.each { |block| puts block.text if block.type == :text }
```

Your colleague's check prints only the text blocks and skips blocks of any other type.